Three features at an online bike shop share one model configuration: tagging new products, answering fit questions in chat, and writing a quarterly sales analysis. All of them run on Claude Fable 5.2 (`claude-fable-5-2`). The tagging job feels slow and expensive for what it does, while the analysis seems worth every token.

One shared setting is the problem. The effort parameter controls thinking depth, and on Claude Fable 5.2 it is also the control for latency and cost. It is meant to be chosen separately for each workload. The Claude API default for this model is `high`, so any feature that sets nothing gets that level. The shop's developer should give each feature its own effort level: lower for tagging, whatever suits chat response times, and `high` for the analysis. Thinking itself stays on in all three, since Claude Fable 5.2's adaptive thinking can't be disabled.